**Q: Does "local mode" just mean any Claude Code session running on my laptop?**

It's narrower than that. For Anthropic's HIPAA configuration, the Claude Enterprise organization setting that brings Claude Code (local mode) and Cowork (local mode) under a Business Associate Agreement (BAA), local mode means a session that runs on a member's own computer in one of three places:

1. Claude Code in the terminal
2. Claude Code in the Code tab of Claude Desktop
3. Cowork in Claude Desktop

Running on your machine is necessary but not enough. The Claude Code extensions for VS Code and JetBrains also run on a member's computer, yet they aren't part of Claude Code (local mode) and the BAA doesn't cover them.